**Valid JSON, wrong front door**

Building manager Grace asks her developer whether a plumber could ever be sent to the wrong apartment now that Claude Opus 5 writes the repair tickets. The developer points out that every ticket parses cleanly and has all its fields.

That answers a different question. The app uses structured outputs, the Claude API feature in which a JSON schema sent in `output_config` sets the fields and their types. A `stop_reason` of `end_turn` in the response shows that Claude finished the reply. Neither the schema nor that value proves the content is right, and a finished ticket can still carry a wrong detail, such as the wrong apartment.

The app should verify such details before acting on the JSON. Here that means checking that the tenant who wrote in lives in the apartment named in the ticket's `unit` field before a worker is sent.